An `error` event on a stream and `stop_reason: "schema_enforcement_failed"` are the two forms in which the Claude Messages API reports output that never matches its schema. On a message thread (beta server-side conversation storage, header `message-threads-2026-08-12`), such a response might not be stored by the API. The SDK's thread helper can nevertheless keep it, so the helper's copy of the conversation may contain a turn that the server does not hold.